**Moments at which a Claude Code mod sees settings being read**

Three moments give a mod the chance to step in on settings: Claude Code's merge of the session's settings once the mods are loaded, a later change to settings or to loaded plugins, and any mod's call to `$.settings.read`. Each of them runs the mod's `settings.read` hook (its event handler for that event). The merge and the later changes count as Claude Code reading settings, and those runs happen only from Claude Code v2.1.304 onward. For installed or `--plugin-dir` mods, the built-in guard may skip the hook on Team or Enterprise logins and managed machines.